**Q: A click errored out in my executor, but not before the site spawned a new tab. Should I put `tab_opened` on the error result, so Claude knows?**

No. In the browser use tool (`browser_toolset_20260801`), `tab_opened` entries live in `state_changes` inside the `browser_state` block, and a result with `is_error: true` never includes that block. A tab that opened during a failed call therefore doesn't get a `tab_opened` entry at all.

Claude still finds out through the inventory. Return the failure as a plain error result with descriptive text, then include the new tab in the `tabs` list on the next successful result. Because `tabs` is always the complete set of open tabs, the extra one shows up there alongside the others.